**Five Qt5 libraries to link with the Zoom Video SDK**

`Qt5Core`, `Qt5Gui`, `Qt5Network`, `Qt5Qml` and `Qt5Quick` are the Qt5 libraries that go next to `videosdk` in a CMake `target_link_libraries` call for a Zoom Video SDK project on Linux:

```cmake
target_link_libraries(${PROJECT_NAME}
    videosdk
    Qt5Core Qt5Gui Qt5Network Qt5Qml Qt5Quick
)
```

The partner-built Zoom plugin for Claude recommends this call for one situation in its "Common Build Errors" guide, filed under linker errors: a build that stops at link time with missing Qt symbols.